Anthropic's test impact analysis process, which selects tests for code changes, was hitting its memory limit by mid-afternoon on most weekdays in March, after February's sharding patch. Sachin Malhotra's September 2026 article lists the quick fixes considered. The team found only four bugs. Swapping the memory allocator did nothing. They did not want to risk memory profiling a singleton, a service running as one instance, that was already under heavy load. Restarting bought less than a day.